**A Link Spend Request doesn't guarantee checkout**

A Spend Request is what a user approves in Link, Stripe's digital wallet, before Claude Duet can pay for a purchase. Approving it doesn't ensure that the order goes through, since a business may decline or block checkout afterward. Some sites can also block Claude Duet from paying. In that case the user may need to finish the purchase themselves. Claude Duet is a research preview for Pro and Max plans in the US.